The server starts, the new encryption key is in place, and yet the credentials that you stored earlier don't work. This happens in self-hosted Claude Managed Agents when the old release was 0.14.0 or earlier and had no encryption key. Adding the database setting `CMA_STORE__CREDENTIALS_ENCRYPTION_KEY` covers the startup requirement only. The remaining step comes after the upgrade, and it is a single command: `cma-server reseal`.